A freelance developer runs an AI scanner overnight against a logging library her client depends on, and by morning she has a stack of possible bugs. She wonders whether to forward the whole batch to the library's maintainers.

Anthropic's article "Preparing your security program for AI-accelerated offense" sets a clear bar: a vulnerability report should go upstream, whether to an open-source project, a dependency or a vendor, only when a human has verified it and is willing to put their name on it. Anthropic's reason is that open-source maintainers already receive large volumes of low-quality automated reports, and many have started ignoring anything that looks AI-generated. Adding volume without signal makes the problem worse for everyone, the reporter included. So she checks each finding herself and sends only the ones she has confirmed and would sign.